**Q: Our team uses Claude Code through Amazon Bedrock. Can we publish artifacts?**

No. Artifacts, the interactive web pages that Claude Code publishes from a session to claude.ai, require the Anthropic API as the model provider. They are not available on Amazon Bedrock, and switching to another cloud doesn't help, because they are also unavailable on Google Cloud's Agent Platform and Microsoft Foundry. If you ask for an artifact in a session on one of those providers, Claude writes a local HTML file or says it cannot publish. To publish, use a session on the Anthropic API that is backed by a claude.ai account on a Pro, Max, Ultra, Team, or Enterprise plan.